To save an afternoon, a solo founder prototyping online music lessons considers pasting his Zoom app secret into the browser code and creating the access token there. The ui-toolkit/web skill in the Zoom plugin for Claude rules this out for the Zoom Video SDK UI Toolkit, the pre-built video UI library he is using. Two of its must-remember rules apply: always generate the JWT server-side, and never expose the SDK secret client-side.

The JWT is the authentication token that the toolkit's config object receives in its required `videoSDKJWT` field. Following the rules, the founder keeps the SDK secret on his server, generates the token there, and lets the browser use only the finished token. The skill lists an official sample repository for this job, videosdk-auth-endpoint-sample, which covers JWT work in Node.js.